**Resource lifecycle verbs in Claude Managed Agents**

The resource lifecycle verbs of Claude Managed Agents are list, retrieve, update, archive and delete. They exist for managing what a workspace accumulates over time, including cleaning up after a run. Archive and delete are separate verbs in the set. Along with MCP (Model Context Protocol) toolsets, vaults, webhooks and `inference_geo` pinning, they are among the pieces needed before an app goes in front of real users.